# FAQ: how does a Claude async tool loop end?

These answers describe Anthropic's Python tutorial loop for async tools on the Claude Messages API. It calls `claude-opus-5-6` directly and runs a slow tool in the background. A *late result* is the final result of such a background call.

**Does `end_turn` mean the program is done?**
Only when no call is running. If work is still in progress, the program waits for a call to finish, sends the late results, and makes another request.

**How long does it wait after the turn ends?**
It waits 30 minutes at most, then ends if nothing has finished. Below, `take_finished(seconds)` blocks until a running call completes or the time passes, and returns the final results:

```python
MAX_IDLE_SECONDS = 1800

if not calls:
    add_response(response.content)
    late_results = take_finished(MAX_IDLE_SECONDS)
    if not late_results:
        return
    add_results(late_results)
    continue
```

`add_response` and `add_results` are the helpers that write to `messages`.

**What happens on `max_tokens`?**
The loop accepts two stop reasons and exits on every other one. The check runs before anything is stored, so that response never reaches `messages`:

```python
if response.stop_reason not in ("tool_use", "end_turn"):
    print(f"Claude stopped early: {response.stop_reason}")
    return
```

If the printed reason is `max_tokens`, raise `max_tokens` in the request.

**What if an exception ends the loop during a held `wait` call?**
A hold is the period in which the loop leaves a `wait` call unanswered while background work runs. A response enters `messages` only once each of its tool calls has a result. During the hold it's still unstored, so an error there can't leave an unanswered call in the history.